Three questions about your own OAuth app are worth asking when customers approve but the Linked billing (beta) code exchange at `auth.claude.com` fails. Does the app have an operator service account? Does it have a default workspace? Has that workspace been archived? A missing account, a missing workspace or an archived one is the usual reason that the exchange returns `unauthorized_client`.